Diego leads platform tooling at a logistics company and has written several Claude Code plugins. He emails them around as zip files, and he wonders whether publishing a proper catalog would mean giving up Anthropic's official one.

It would not. Claude Code users can create and run a plugin marketplace of their own alongside Anthropic's marketplaces. A marketplace is a catalog of plugins that a repository defines in its `.claude-plugin/marketplace.json` file, and Claude Code's "Create a marketplace" guidance covers building one. Colleagues then add Diego's repository and install from it in a session:

```
/plugin marketplace add <owner>/<repo>
/plugin install <plugin>@<marketplace-name>
```

The name after `@` comes from the `name` field in his `marketplace.json`. His marketplace counts as third-party, so Anthropic doesn't review it, and colleagues should read "Plugin security and trust" before adding it.